Someone who wants to do deep research on companies and contacts while staying in a Claude conversation can turn to Clay, which has a listing in the Claude marketplace on claude.com. Prospecting inside Claude is the purpose that the listing states, and three short phrases make up Clay's tagline there: "Find prospects. Research accounts. Personalize outreach".